`rubric` cannot be skipped when sending `user.define_outcome`, the event that sets a graded goal in Claude Managed Agents (beta). Its content is Markdown that lists explicit criteria, each of which can be graded independently of the others. If the event is placed in `initial_events` (the array that seeds a session at creation) and has no `rubric`, the whole create request is rejected with a 400.